**Reopening a closed Safety Case**

*Q: We want to revise our determination on a Safety Case that closed last week. If I overwrite the JSON in `review-responses/`, it reopens and takes the new answer, right?*

It won't. Closure is final in Enterprise Frontier Safeguards (beta). A Safety Case, Anthropic's request for your team to investigate a set of messages, never returns to `open` after its `status.type` becomes `closed`. Anthropic disregards any response file that you write to the Case bucket after that point.

Replacing a response file is possible only until Anthropic reads a valid one. The first valid response that it reads is the one that counts, and it can't be changed afterward. Settle the `determination`, either `violation` or `no_violation`, before a reviewer uploads the file.